**`/api/v2/custom-content` in Confluence Cloud**

`GET/POST /api/v2/custom-content` is the Confluence Cloud endpoint for custom content, meaning content types defined by an app. The API reference in the confluence plugin of Anthropic's claude-tag-plugins repository marks its `type` parameter as required and lists `space-id` as a second parameter. Two related paths cover per-page filtering and work on a single item.

```
GET/POST       /api/v2/custom-content           params: type (required), space-id
GET            /api/v2/pages/{id}/custom-content
GET/PUT/DELETE /api/v2/custom-content/{id}
```